**One script for both our Platform tunnel and our Enterprise tunnel?**

*We use Claude Enterprise and are about to start on Claude Platform too. I hoped to reuse the same bearer token and headers everywhere and begin today.*

Expect two obstacles. MCP tunnels on Claude Platform are in research preview, so you have to request access first, at https://claude.com/form/mcp-tunnels. Authentication also isn't shared between the products. The Workload Identity Federation token with the `workspace:manage_tunnels` scope and the request headers used with the Tunnels REST API are for Claude Platform. A tunnel in Claude Enterprise has its own tunnel credentials, so the Platform token and headers don't apply to it. Your script needs separate credential handling for each.